Long-term fundamental research can run into reviewers who expect impact right away, because the scientist and the reviewers hold different values about when impact ought to appear. Stating the intended time horizon outright, and backing it with historical examples that followed comparable timelines, is the recommended response. The Optimization Function Selection reference in Anthropic's bio-research plugin, part of the scientific-problem-selection skill, names this situation "time horizon mismatch" in its Phase 6.